**A new file appeared after checking a change**

Marcus typed `/verify` in Claude Code to build and run his API and confirm a fix. Afterward he found `.claude/skills/verify/SKILL.md` in his working tree and worried that committing it would mean noisy diffs every session.

When the bundled `/verify` skill has to build and drive an app without a recorded recipe, it writes what worked to that path at the repo root, or in the touched package directory in a monorepo. Later runs and other agents follow the same steps. At the repo root, the recorded skill replaces the bundled `/verify`.

Marcus can commit it. Claude edits the recorded file only when it steered a run wrong, such as a command that failed or a missing step, so there are no per-session diffs.